`supports1m` and `prefer1m` are fields on an `inferenceModels` entry in Claude Desktop on third-party (3P). Together they suit a model that the deployment serves with a 1M context window and that isn't an alias for a Claude model with a native 1M window:

```json
{
  "inferenceModels": [
    {
      "name": "acme-claude-large",
      "supports1m": true,
      "prefer1m": true
    }
  ]
}
```

After a relaunch, new chats, tasks, and Code sessions on the model request the 1M window from the provider. With only `supports1m`, just the sessions started on the **1M context window** entry get it. Set these only if the model accepts 1M-token requests.